**Scoring Rubric for the Layout of a Claude API Cost Report**

A reviewer can grade the structure of a report from the `/claude-api cost-optimize` workflow, which lowers Claude API spend per completed task, on four criteria. A *lever* is one cost-reducing change, such as prompt caching or lower `effort`.

**Criterion 1: section order.** Full marks require six sections in this sequence:

1. Starting assumptions: scope, quality bar, baseline, platform, and pages fetched with dates
2. Token profile
3. Ranked shortlist
4. Proposed changes
5. Levers skipped
6. Next step or approvals needed

Deduct for a missing or misplaced section. Do not deduct for other formatting choices, because only this order and the shortlist's columns are fixed.

**Criterion 2: shortlist columns.** The table header reads:

```
Lever | Type (free win / tradeoff) | Savings ceiling | Data source (measured / usage logs / code estimate)
```

Every row must say whether the lever is a free win, which lowers cost without lowering output quality, or a tradeoff, which exchanges cost for intelligence. Every row must also name where its figure came from. The ceiling has to be stated in the unit tier that the data can support.

**Criterion 3: caption.** The rows are sorted by savings ceiling, and that sort says nothing about which change goes in first. The table needs the caption "ranked by savings ceiling, not application order." Without it, a reader may treat the top row as the first diff.

**Criterion 4: rejected options.** Each lever that was deliberately passed over appears under "Levers skipped" with its reason. That includes levers dropped because the project's platform doesn't offer them. An unexplained gap fails this criterion, since the next person would have to argue the same choice again.